**I asked Claude in Slack what it can access from this channel, and the tool I connected isn't on the list. Where do I look?**

Go to the Claude Tag admin page at `claude.ai/admin-settings/claude-tag` and open the **Claude's connectors** tab under **Claude's access**. That tab shows each service Claude connects to with its own credentials, and what you find there decides the fix.

If the tool isn't on the tab, connect it again. If the tool is there, the likely issue is where it applies: open the connector's page and check that it applies to the Slack channel where you asked the question. After either fix, ask `@Claude what can you access from this channel?` again in a new thread.